A dropdown in an airline's internal admin tool lets staff pick a Slack workspace and view Claude's settings. The cargo division's workspace, part of the airline's Slack Enterprise Grid, never shows up, and the developer suspects a pagination bug.

The dropdown is filled by List Slack Workspaces from the Claude Tag API, which is in beta and offered only to Claude Enterprise organizations. Confirming that the code reads every page is worthwhile, since each list is paginated. If the workspace is still absent once `next_page` is `null`, consider a known gap: Grid workspaces that aren't set up are missing from the list.

The API therefore can't serve as the roster of an organization's Grid workspaces. The place to check for workspaces that aren't set up is claude.ai. A note under the dropdown can tell staff that the options may be incomplete and point them there.